Every time a risk review comes due, a bank analyst logs into five different systems, copies out the data, reads through it and updates the assessment by hand. He would like help, but he wants to know who would make the call.

Anthropic's article "Building AI agents for financial services" uses this very task as its illustration. An AI agent, meaning an autonomous system that works with little intervention, monitors transaction patterns across those systems and recognizes concerning trends. It then drafts updated risk recommendations based on current regulations and routes them to the right analyst for approval. The division of labor is explicit in the article: "The agent handles the coordination and analysis, while the analyst makes the final decision." The analyst's manual gathering goes away, and his approval remains.